**The apply went through, yet the nightly deployment is still paused**

Consider a nightly Claude API deployment that the server paused after a failed run. Your next `ant apply` (`ant` CLI 1.30.0 or later) refuses, because pausing and unpausing count as edits outside the files. You confirm that nobody else changed your resources, override the refusal for that single run, and find the deployment still paused. That result is expected. The override flag, `--force`, overwrites outside changes, which is why the check comes first, but it leaves a paused deployment paused.